**One fixed proxy address for the app, the agent and the shell**

To send Claude Desktop on 3P through a single proxy such as `http://proxy.example.com:8080`, an administrator supplies that address once in managed configuration. App traffic then passes through it, and every Claude Code engine session on the device gets it in the `HTTPS_PROXY` and `HTTP_PROXY` variables. Commands running in the sandboxed shell receive those two variables as well, on macOS and Windows. Connections to loopback addresses and `.local` hosts remain direct. The key that holds this `http://` or `https://` address is `egressProxyUrl`, which needs Claude Desktop 1.44121.1 or later.